**Signing up for Claude Platform on AWS feels glitchy: no progress bar, a flash of "Not found", and a page saying I'm on the wrong account. Which of these should I worry about?**

Each has a simple explanation or fix.

The **Sign-up in progress** banner is static and has no progress bar. Sign-up takes a few minutes while AWS provisions your account, so stay on the page.

A "Not found" message might appear briefly during the sign-in redirect, and you can dismiss it.

"Signed in as a different account" can appear after you follow the emailed setup link. Click **Log out and continue**, and the page reauthenticates you with the email address you entered during organization setup.